# How to map an internal console's buttons to IAM permissions

An internal console for Claude Models on Google Cloud (Anthropic managed) can hide actions that would fail with HTTP 403. Each API route needs one `claude.googleapis.com` permission, so a lookup table is enough.

**Step 1.** Record the permission behind each button. This Python dictionary holds plain strings:

```python
BUTTONS = {
    "List agents":       "agents.list",
    "Agent versions":    "agents.get",
    "Send event":        "sessions.update",
    "Remove resource":   "sessions.update",
    "Archive session":   "sessions.archive",
    "Archive thread":    "sessions.archive",
    "List vaults":       "vaults.list",
    "View credential":   "vaults.get",
    "New vault":         "vaults.create",
    "Add credential":    "vaults.update",
    "Delete credential": "vaults.update",
    "Archive credential": "vaults.archive",
    "Delete vault":      "vaults.delete",
}
```

**Step 2.** Check the entries that share a permission. `sessions.update` covers `POST /v1/sessions/{session_id}`, `POST /v1/sessions/{session_id}/events` and every addition, change or removal of a session resource. `sessions.archive` serves both sessions and threads. Credentials use vault permissions: `vaults.update` creates, changes and deletes them and also updates the vault, while `vaults.archive` archives a credential or the whole vault. `agents.get` reads an agent as well as `GET /v1/agents/{agent_id}/versions`.

**Step 3.** Show four buttons to holders of `roles/claude.viewer`: List agents, Agent versions, List vaults and View credential. Their permissions (`agents.list`, `agents.get`, `vaults.list`, `vaults.get`) are in all three predefined roles.

**Step 4.** Show the other nine only to holders of `roles/claude.user` or `roles/claude.admin`. These roles alone include `sessions.update`, `sessions.archive`, `vaults.create` (`POST /v1/vaults`), `vaults.update`, `vaults.archive` and `vaults.delete` (`DELETE /v1/vaults/{vault_id}`).

Some routes might not be available to a given organization, so confirm feature availability before adding a button.